**`destination_id` and `anthropic-version` on the telemetry destination test**

`destination_id` is the path parameter of the Claude API endpoint `POST /v1/organizations/telemetry_destinations/{destination_id}/test`. It is a string holding the ID of the telemetry destination to test, and such IDs start with `tdst_`. The endpoint also accepts an `anthropic-version` header, a string that is optional here; a value such as `2026-10-21` can be sent with the request.